**I'm designing a new agent harness for Claude Fable 5.1. How do I handle tools so that thinking never gets invalidated by them?**

Follow two rules. First, freeze each tool's text, meaning its name, description and `input_schema`, for the life of the conversation. If descriptions are generated from templates or updated by deployments, capture them once when the conversation starts and resend that copy. This prevents `tool_schema_changed`, the pattern the Claude API's prefix check reports when a definition differs from the one in place when a `thinking` block was produced. Second, when the agent needs to gain or lose a tool, add or withdraw it by reference and leave the tool list unedited. This prevents `tool_set_changed`, the pattern for an added or removed plain tool.